**We extract invoice fields with Claude API structured outputs, and a rare 200 response crashes our JSON parser. What check is missing?**

Most likely a look at `stop_reason` ahead of the parse step. Structured outputs shape the response to a schema you supply, but a refusal outranks that schema. When a safety classifier declines the request, the API still answers with HTTP 200, sets `stop_reason` to `"refusal"`, and gives no assurance that the output fits the shape you asked for.

Branch on the stop reason first, and let only non-refused responses reach the parser. A refusal that came before any output has empty `content`. One that came partway leaves incomplete blocks, which you should throw away instead of trying to repair.